**The `--session-id` flag**

`--session-id` tells the `ant` CLI which single Claude Managed Agents session a command acts on. With `retrieve` it fetches that session, with `archive` it makes the session read-only for good, and with `delete` it removes the session permanently.

```sh
ant beta:sessions retrieve --session-id "$SID"
ant beta:sessions archive  --session-id "$SID"
ant beta:sessions delete   --session-id "$SID"
```

Ops and inspection calls like these are typically typed in a terminal rather than written into application code.